The two-tier refresh schedule governs how the Anthropic SDK renews the Claude API access token it caches under Workload Identity Federation. The advisory refresh, at 120 seconds before expiry, attempts a new exchange. If the token endpoint is unreachable then, the SDK goes on serving the cached token, which stays valid for roughly 90 more seconds. The mandatory refresh comes at 30 seconds before expiry, and a failed exchange at that point results in an error because the cached token is too near expiry to be safe.